Four nested builders carry a raw JSON schema into a Claude Java SDK request for structured outputs, meaning responses that follow the schema. Outermost is `MessageCreateParams.builder()`, which accepts an `OutputConfig`. That config wraps a `JsonOutputFormat`, which wraps the schema. The innermost builder, where `type`, `properties`, `required` and `additionalProperties` are each set as a `JsonValue` through `putAdditionalProperty`, is `JsonOutputFormat.Schema.builder()`.

```java
MessageCreateParams createParams = MessageCreateParams.builder()
    .model(Model.CLAUDE_OPUS_5_6)
    .maxTokens(1024)
    .outputConfig(OutputConfig.builder()
        .format(JsonOutputFormat.builder()
            .schema(JsonOutputFormat.Schema.builder()
                .putAdditionalProperty("type", JsonValue.from("object"))
                .putAdditionalProperty("properties", JsonValue.from(Map.of("urgent", Map.of("type", "boolean"))))
                .putAdditionalProperty("required", JsonValue.from(List.of("urgent")))
                .putAdditionalProperty("additionalProperties", JsonValue.from(false))
                .build())
            .build())
        .build())
    .addUserMessage("Is this ticket urgent? The server is down.")
    .build();
```